The appeal of summary indexed documents comes down to two advantages over traditional retrieval-augmented generation (RAG) methods. It ranks documents for retrieval more efficiently, and it uses less context. The approach has Claude generate a concise summary of each document and then rank those summaries by relevance to a query. These properties make it a fit for exploring a large collection of documents, such as a body of legal agreements.